**Troubleshooting: Claude Code environment problems and the releases that addressed them**

Each entry names the Claude Code version that introduced the relevant control. Check the installed version first with `claude --version`.

**Claude Code detects the wrong shell.** This can matter when the login shell differs from the shell actually used for work. Version 2.0.65 (December 11, 2025) added the `CLAUDE_CODE_SHELL` environment variable to override automatic shell detection.

**The `@` file search does not suit the project.** The `fileSuggestion` setting, also new in 2.0.65, accepted custom commands for `@` file search.

**An MCP server needs to be switched off or on quickly.** Version 2.0.60 (December 6, 2025) enabled a pair of commands for toggling servers:

```text
/mcp disable [server-name]
/mcp enable [server-name]
```

**Slash commands do nothing.** Look at how Claude Code was launched. The `--disable-slash-commands` CLI flag, added in 2.0.60, disabled all slash commands.

**Windows seems to use managed settings from an unexpected folder.** Starting with 2.0.58 (December 3, 2025), `C:\Program Files\ClaudeCode` took preference whenever it existed. Anthropic announced in that release that a future version would remove support for `C:\ProgramData\ClaudeCode`.

**The VS Code extension will not show in the right sidebar.** Secondary sidebar support, which kept the file explorer on the left, came in 2.0.56 (December 2, 2025). Confirm that VS Code is 1.97 or newer and that the sidebar is the Preferred Location in the config.

**The autoupdater is off for no obvious reason.** Run `/doctor`, which began showing why the autoupdater was disabled in 2.0.67 (December 12, 2025).